**Risk register for a self-hosted Claude Managed Agents upgrade**

R1, R2, R5 and R6 concern upgrades from 0.17.0 or earlier. R3 and R4 concern secrets that earlier releases could expose.

**R1. Tokens refused during the issuer's move to HTTPS.** The server rejects all of a provider's tokens while its `iss` claim differs from `issuer_url`. *Control:* confirm that subjects match at the HTTPS address (otherwise stop and follow the new archive's documentation), add the HTTPS URL to other services' rules, change `iss` and the running release's `issuer_url` together, then set the URL in the new release's settings.

**R2. A rule on `sub` misses new agent tokens.** The claim now ends with `/issuers/<tenant>/agent/<agent-id>`, `<tenant>` normally being `default`. *Control:* where `agent_id` can't be used, match both the current value and this format.

**R3. A replacement key leaks like the original.** *Control:* remove the server API key from your own worker's environment variable before replacing it and your environment keys. Redo the `srt` sandboxing script and its policy from the new archive's documentation before replacing the environment key.

**R4. Egress gateway credentials readable by sandbox code.** This affects `environment_variable` credentials whose value contains `%25` or ends in `%2`. *Control:* replace them after every egress gateway is upgraded.

**R5. Automated sync interferes while the sample server API key is replaced on Kubernetes.** A tool such as Argo CD can undo changes and restart what was stopped. *Control:* disable the sync until everything runs and the tool's source matches the deployment.

**R6. Shell values reach the server during that replacement on Docker Compose,** and it uses them for model calls. *Control:* run `unset ANTHROPIC_BASE_URL ANTHROPIC_API_KEY ANTHROPIC_AUTH_TOKEN`, export any custom `COMPOSE_PROJECT_NAME`, and list every file in `COMPOSE_FILE` when using extras, including `docker-compose.yml` and any `docker-compose.override.yml`.